**Get Service Account Workspace Member (Claude API)**

Get Service Account Workspace Member is the Claude API endpoint for retrieving one service account's membership in one workspace. Both identifiers appear in the path of a GET request:

```
GET /v1/organizations/workspaces/{workspace_id}/service_accounts/{service_account_id}
```

Calling it requires an OAuth access token with the `org:admin` scope. The endpoint does not take Admin API keys as credentials.